**Beginner question: which value from a Claude Files API upload should my TypeScript app hold on to so it can inspect or remove the file later?**

Keep the `id` that `client.files.upload()` returns. It is a string such as `file_011CNha8iCJcU1wXNR6q4V8w`, and it serves as the file's handle: per-file methods like `client.files.retrieveMetadata` and `client.files.delete` take it as their string argument.

```typescript
import Anthropic, { toFile } from "@anthropic-ai/sdk";
import fs from "fs";

const client = new Anthropic();

const uploaded = await client.files.upload({
  file: await toFile(fs.createReadStream("report.pdf"), undefined, {
    type: "application/pdf",
  }),
});

const meta = await client.files.retrieveMetadata(uploaded.id);
await client.files.delete(uploaded.id);
```

This requires SDK 0.119.0 or later, without a beta header. The Files API is unavailable on Amazon Bedrock and Google Vertex AI.